**Q: My understanding is that clickable buttons and custom slash commands in Zoom chat are on the bot side, not the send-as-a-user side. Is that how the Zoom plugin's chat skill treats them?**

Yes. The Zoom Team Chat skill (`build-zoom-team-chat-app`), part of the partner-built Zoom plugin in anthropics/knowledge-work-plugins, lists its interactive features under the Chatbot API, the integration type that sends messages as a bot identity. Four features are in that group, each with its own example: button actions for handling button clicks, form submissions for processing form data, slash commands for creating custom commands, and dropdown selects, which are channel or member pickers. The Team Chat API, by contrast, sends messages as a real authenticated user.